The "Immediate actions" checklist closes the triage template of the `/demand-received` skill in the litigation-legal plugin of Anthropic's claude-for-legal repository. It tracks five items for an inbound demand letter: whether a legal hold was issued, whether a matter was created in the log, which counsel was assigned, whether insurance was tendered, and internal escalation to the GC, CFO or business lead. If no hold has been issued, the checklist says to run:

```
/legal-hold [slug] --issue
```